Before giving up part of a crowded week, a head of platform engineering named Elena wants to know what she would get from an online session for people in her role. She has sat through one-way presentations before and would like a chance to question the presenter about managing a large team.

Each session of the Guest Lecture Series: Leadership in Engineering, a webinar series on claude.com, has three components. The first is lessons from leaders who are running large engineering teams today. The second is a set of clear learning objectives that attendees can "evaluate, apply, or debate," so Elena could test an idea against her own team, put it to use, or argue with it. The third is open discussion and Q&A with the speaker, which follows the lessons and is where she could raise her question directly.